Why would `` `tool_result` blocks must come before other content `` appear when the message with the late result contains nothing except `tool_result` blocks? The reason is that the Claude Messages API merges consecutive `user` messages. With async tools, a late result is a `tool_result` for a call that already had a running result, and text or an image in the `user` message directly before it counts as preceding it. The 400 error is raised just as if both were in one message. That earlier content has to move after the results or be dropped.